**Review of a draft announcement about the new Claude Organization settings menu**

A colleague drafted a short internal message about the new Organization settings menu in Claude. Four lines of the draft follow, each with the reviewer's comment.

Draft: "Every Claude user is getting a redesigned Organization settings menu."

Comment: Please narrow this. The new menu is coming to Organization settings on Team and Enterprise plans.

Draft: "After the change, recheck your permissions and rebuild your bookmarks."

Comment: This asks people for unnecessary work. Settings, permissions, and saved links do not change with the new menu, so the line should say that all three stay the same.

Draft: "You can tell that you have the new version if the search box is in the menu."

Comment: The test is reversed. The sign of the new menu is a search box at the top of the page rather than in the menu.

Draft: "Select 'Back to app' to edit your personal settings."

Comment: Two different exits are mixed together here. "Back to app" returns you to Claude. It is at the bottom of the menu, and the instruction applies only if you see it. Changing your own settings takes another path: open your profile menu and select "Settings."

The revised last line could read: "To go back to Claude, select 'Back to app' at the bottom of the menu if it is shown. For your own settings, choose 'Settings' from your profile menu."